**Q: How is the commercial-legal amendment-history skill supposed to find and sort contracts once it connects to a CLM or a document repository?**

Both integrations are marked "coming soon" in the amendment-history skill of the commercial-legal plugin in Anthropic's claude-for-legal repository, but the skill describes the approach for each, if connected. For the CLM integration, Claude would search by counterparty name or agreement title, pull the base agreement and all amendments, and order them by the execution dates that record metadata typically includes. For the document repository integration, Claude would search by counterparty name or filename, look for patterns like "Amendment", "Addendum", "Amendment No. 1", "First Amendment" or numbered suffixes, pull all matches, and sort them by file date or filename numbering.